**I hold a Compliance Access Key, not an admin key. Am I locked out of seeing which connectors members have requested?**

No, provided the key has the `read:compliance_org_data` scope. On December 9, 2026, a Compliance Access Key with that scope became able to read an organization's connectors and connector requests through the Connectors API, which is part of the Admin API. The Connectors API was in beta for Claude Enterprise organizations.

If you also want to know what happened to those requests, look at the Compliance API Activity Feed. It records the approvals, denials, and blocks that Enterprise Admin API keys make.